What argument does the traces content mode setting take in the Anthropic Go SDK? The setting is an OpenTelemetry client option, `option.WithOpenTelemetryTracesContentMode`, supplied when the Claude API client is constructed. It expects a content mode value, and such a value is found in the same `option` package. One that can be passed is `option.OpenTelemetryContentModeContent`, shown here beside a tracer provider option:

```go
client := anthropic.NewClient(
    option.WithTracerProvider(provider),
    option.WithOpenTelemetryTracesContentMode(option.OpenTelemetryContentModeContent),
)
```